Sofia is debugging her modified copy of the computer-use-best-practices project from Anthropic's claude-quickstarts repository. She'd like to look back over a finished run, try one tool by hand, and see how a point on a shrunken screenshot relates to the original.

The `dev_ui/` directory holds three developer UIs that match those needs. `trajectory_viewer/` is a Streamlit transcript viewer for recorded runs. `tool_panel/` is a FastAPI tool-tester with per-tool forms and click-to-coordinate, built for exercising tools by hand. `localization_demo/` is a label-localization demo of the resize/rescale round-trip.

All three share design tokens kept in `assets/anthropic.css` inside `dev_ui/`, so that stylesheet is where Sofia looks for the styling values the viewer, the panel and the demo have in common.